**Why did the first session of the long-horizon coding agent demo on a new AWS account write no code at all?**

LEARNINGS.md in `anthropics/riv2025-long-horizon-coding-agent-demo` names an IAM mismatch as the primary cause. The CDK-generated `AgentCoreBedrockInvokePolicy` allowed only this resource:

```
arn:aws:bedrock:<REGION>::foundation-model/anthropic.*
```

The demo's default model, `us.anthropic.claude-opus-4-6-v1`, is a cross-region inference profile, and its prefix is `us.anthropic.*` rather than `anthropic.*`. The wildcard `anthropic.*` does not match `us.anthropic.*`, so the policy did not cover the model the agent was calling.

As a result, `InvokeModel` calls failed silently with access denied. CloudWatch Logs permissions were missing as well, which meant that no error was ever visible.